**One paused `pip install`, three possible replies**

An agent on Claude Managed Agents (beta) has its `bash` tool under the `always_ask` permission policy, which makes each call wait for approval. The agent tries to install dependencies, and the event stream shows:

```json
{
  "type": "agent.tool_use",
  "id": "sevt_01def...",
  "name": "bash",
  "input": {
    "command": "pip install -r requirements.txt"
  },
  "evaluated_permission": "ask",
  "evaluation": {
    "type": "always_ask"
  },
  "processed_at": "2026-03-25T14:01:45Z"
}
```

The `"ask"` outcome marks the pause, and `evaluation.type` names the policy behind it. The `id` is what a reply passes as `tool_use_id`.

**Reply 1: allow it from Python.** Send a `user.tool_confirmation` event to the session. The IDs below are full-length samples; substitute your session's ID and the paused event's `id`.

```python
client.beta.sessions.events.send(
    "sesn_011CZkZAtmR3yMPDzynEDxu7",
    events=[
        {
            "type": "user.tool_confirmation",
            "tool_use_id": "sevt_011CZkZbMpR8aS3Wtv5Yq2Ln",
            "result": "allow",
        },
    ],
)
```

The command then runs.

**Reply 2: deny it from Python.** The method is identical. Change `"result"` to `"deny"` and add a `"deny_message"` with the reason, such as "The dependencies are already installed." The install never executes. The agent receives a tool result saying that the call was rejected, with your message included.

**Reply 3: decide at the terminal.** A developer who would rather answer interactively runs `ant beta:sessions connect`. The command connects to the session, shows the waiting call, and sends the confirmation event as soon as the developer allows or denies it.

Whichever reply is used, the session continues once no blocking call remains unresolved.